A backend engineer at a gym franchise assumed her screening service would poll Anthropic for new staff messages, and she started writing a scheduled job.

Inference hooks, offered to Claude Enterprise organizations, work the other way: Anthropic calls her service, which acts as the organization's AI security server. The sequence has three steps before a decision takes effect.

1. A user submits a prompt on a governed surface.
2. Anthropic makes an HTTPS `POST` to the endpoint the organization configured, and the body holds the conversation transcript.
3. The server evaluates it and replies with an allow or deny verdict inside the verdict timeout.

The organization configures that timeout, and it is 5 seconds by default. She replaces the scheduled job with a handler that answers the `POST` in time, because a late reply leaves the outcome to the failure handling setting: block, or allow without inspection.